**`${CLAUDE_PROJECT_DIR}` in Claude Code skills**

`${CLAUDE_PROJECT_DIR}` is a Claude Code skill variable whose value is usually the directory the session started in. A skill uses it to reference project-local scripts or files, independent of where the skill is installed. This path, for example, names a helper script kept in the project's `.claude/hooks` folder:

```text
${CLAUDE_PROJECT_DIR}/.claude/hooks/helper.sh
```